Kenji is about to ship a change to a shared authentication service. He worries about how far a mistake could spread, which other systems depend on his service, and which teams he should warn before he presses deploy.

The Rootly plugin for Claude includes `deploy-guardian`, described in its marketplace listing as a deployment safety specialist. It addresses Kenji's three worries directly. It performs blast-radius analysis, which looks at how widely a change could affect things. It runs downstream dependency checks on the systems that rely on the one being changed. It also handles cross-team coordination planning. `deploy-guardian` belongs to the deploy-safety side of the Rootly plugin, whose listing says it aims to help teams prevent incidents before deploy.